**`$.process.open` and `view.isScrolledBack`**

`$.process.open` and `view.isScrolledBack` are two additions for mods in Claude Code 2.1.336. The first lets a mod hold a long-lived child process. The second lets a mod tell when the fullscreen transcript has been scrolled away from the bottom. Both names appear in a single "Added for mods" entry of the Claude Code changelog:

```
$.process.open
view.isScrolledBack
```